One command that runs in a session's sandbox never comes to the client for confirmation in Claude Managed Agents on Amazon Bedrock. The command is fixed, and the service is what runs it. Its purpose is to build a list of the skills in the folder of skills supplied for the sandbox, a list that reaches the model only when `bash` is enabled on the session's agent. The API reference describes this under `BetaManagedAgentsSandboxSkillParams`.